**Q: Say Claude Fable 5 has already streamed half a paragraph to my user and then the classifier blocks it. I figured I'd have to wipe the text and open a new stream to Opus 4.8. Is that how it goes?**

Not with server-side fallback configured. If you sent `fallbacks` with `claude-opus-4-8` and the beta header `server-side-fallback-2026-06-01` (Claude API or Claude Platform on AWS), the retry takes place on the stream you already have open. The partial Fable 5 output is kept, a `{"type": "fallback"}` content block marks where the switch happened, and Opus 4.8 continues from the partial text. Nothing that was streamed is ever discarded, so there is nothing to erase. The final message holds the partial output, then the fallback block, then the continuation.